`_additionalProperties()` is the method in the Anthropic Java SDK that gives access to undocumented response properties. The SDK's types are built for the documented Claude API, and this method is part of its support for working with undocumented or not yet supported parts of that API. It applies to reading responses; undocumented request parameters are set through separate methods such as `putAdditionalBodyProperty`.